**Q: New to this. The Zoom Meeting SDK join call wants a key and a "signature." Where do those come from?**

The SDK Key and SDK Secret are credentials that you obtain from the Zoom Marketplace. The signature is something you generate: it is a JWT (JSON Web Token) signed with the SDK Secret. The Zoom plugin's `build-zoom-meeting-sdk-app` skill lists both among the key concepts of the Zoom Meeting SDK. It also warns never to expose the SDK Secret in client code, and says to generate signatures server-side. In the web quick start, the key and the signature are passed to `ZoomMtg.join` as `sdkKey` and `signature`.